Scheduled deployment is the name of the Claude Managed Agents (beta) feature that creates sessions without a caller. It holds a recurring cron schedule, and every firing of that schedule produces a new session for the agent autonomously. A deployment that fires once an hour therefore creates a session each hour. The feature suits work whose cadence is predictable, such as an hourly monitor, nightly triage or a weekly compliance scan.